**Q: I'm new to Python. I have a PDF on my disk and want to send it to Claude through the API. How do I turn the file into something I can put in a request?**

Open the file in binary mode and base64-encode its bytes into a string. Base64 is an encoding that represents binary data as text.

```python
import base64

with open("earth.pdf", "rb") as f:
    file_bytes = base64.standard_b64encode(f.read()).decode("utf-8")
```

The `"rb"` argument opens the file for reading raw bytes, `f.read()` loads them, `base64.standard_b64encode` encodes them, and `.decode("utf-8")` turns the encoded result into an ordinary string. Replace `earth.pdf` with your own file name. The resulting `file_bytes` string goes in the `"data"` field of a `"document"` content block whose media type is `"application/pdf"`.